**Practice settings compared: the product-legal cold-start interview**

Anthropic's GitHub repository anthropics/claude-for-legal contains the product-legal (Product Counsel) plugin. Its `cold-start-interview` skill configures the plugin for a particular user, and the last question of Part 0 asks about the practice setting. There are five possible answers: solo / small firm (no hierarchy), midsize / large firm, in-house, government / legal aid / clinic, or a practice that fits none of these. The skill instructs Claude to save the answer in the practice profile, the user's plugin configuration, under the heading `## Who's using this`.

The four standard settings lead to different follow-up questions.

| Setting | What the skill tells Claude to ask | Other adjustments |
|---|---|---|
| Solo / small firm (no hierarchy) | "when do you call in outside counsel or a colleague for a second opinion" | Escalation-chain questions are skipped. |
| Midsize / large firm | The approval chain, billing thresholds, and who signs off above the user | None is specified. |
| In-house | The escalation matrix, who the GC/CLO (general counsel or chief legal officer) is, and when something goes to the business | None is specified. |
| Government / legal aid / clinic | Any restrictions on practice | The escalation structure stays, and its roles are relabeled. |

The solo branch changes the most. Its second-opinion question replaces "who approves above your threshold," and the escalation matrix, which records where issues go, maps to *consult* rather than *route for approval*. The question about what the GC asks in every review is reworded as "what do you always double-check before shipping."

The government, legal aid and clinic branch is a lighter adaptation. Claude substitutes the supervision chain used in that setting, such as a supervising attorney, a director or an oversight committee.